**Verified Claude billing addresses stop following the payment method**

A verified billing address, meaning one that differs from the payment method address and that Anthropic's Support team has confirmed from the customer's documentation, does not update automatically when the customer changes payment methods. This is an exception for plans such as Claude Pro, Max and self-serve Team, where the billing address is otherwise set to match the payment method's address.